Before his company moves to an organization managed in Anthropic's Enterprise Admin Console, Dmitri, who looks after the developer laptops, needs to know what becomes of the Claude Code configuration already deployed on each machine once a developer signs in.

Claude Code 2.1.337, dated December 4, 2026, changed this sign-in so that four pieces of the computer's managed configuration survive, in two different ways. The managed allow rules and the default mode are kept. The status line and the MCP server list are also kept, but only as long as the console has none of its own.

For Dmitri this means that the allow rules and default mode he deployed stay in place after sign-in. The laptop's status line and MCP server list remain where the console defines none, so he checks the console for both before the rollout.